**Value shapes in a TRES Finance ledger URL**

The tres-ledger-link skill, part of the TRES Finance plugin for Claude Code, builds links to the Transactions tab of the TRES Finance ledger. Each link is `https://<org-subdomain>.tres.finance/ledger` followed by a query string, and each parameter expects a value of a particular shape.

*Single values.* Three parameters hold exactly one item. `savedFilters` takes one saved-filter ID, while `description` and `globalSearch` each take a single string. A link that opens a saved filter needs nothing else:

```
https://<subdomain>.tres.finance/ledger?savedFilters=12345
```

*A code or free text.* The notes filter, `commentContains`, accepts either kind of input. The value `1` keeps transactions that have notes, and `-1` keeps those without notes. The value `0` means show all, so the parameter is left out of the URL in that case. Any text string is used to search the content of notes.

*Lists.* Multi-select filters such as `platforms` put every item under one key, separated by commas. The correct form is `?platforms=ethereum,bsc`; repeating the key, as in `?platforms=ethereum&platforms=bsc`, is forbidden.

*Flags.* Boolean filters such as `showSpam` and `missingFiat` are included only when true. The skill never allows `=false`, because false is already the default.

*Ranges.* `amountBetween` is written `<min>,<max>` and always contains exactly one comma, even when one end is open. The skill's example for USD-only large transfers of 50k or more leaves the maximum empty and keeps the comma:

```
https://<subdomain>.tres.finance/ledger?assetClasses=FIAT&amountBetween=50000,&amountAsset=USD
```